# Design note: an airport weather tool with manual handling

**Context.** Our Ruby service will let `claude-sonnet-5-6` request the weather at an airport through the Anthropic Ruby SDK. We want our own code to execute each tool call.

**Schema.** The airport is a separate `Anthropic::BaseModel` subclass that the tool's input nests as a field type.

```ruby
class Airport < Anthropic::BaseModel
  required :code, String
  required :name, String
end

class AirportWeatherInput < Anthropic::BaseModel
  required :origin, Airport
end

class AirportWeather < Anthropic::BaseTool
  doc "Get the current weather at an airport"
  input_schema AirportWeatherInput

  def call(input) = ...
end
```

**Tool class.** The tool is a subclass of `Anthropic::BaseTool` with three parts. `doc` describes it, `input_schema` attaches the model, and `call` holds the implementation, elided here. Specifying `input_schema` is mandatory. We leave `#parse` alone for now. It is the method to override if the tool call arguments ever need pre-processing ahead of `#call`.

**Request flow.** With manual tool handling, an instance of the tool goes in the `tools:` array of `client.messages.create`, where `client` is the SDK client.

```ruby
message = client.messages.create(
  model: "claude-sonnet-5-6",
  max_tokens: 1024,
  messages: [{role: "user", content: "What's the weather at JFK?"}],
  tools: [AirportWeather.new]
)

if message.stop_reason == :tool_use
  tool = message.content.grep(Anthropic::Models::ToolUseBlock).first
  # run the weather lookup, then send tool_result back
end
```

**Consequences.** Three jobs fall to our code. It compares `stop_reason` with the symbol `:tool_use`, it executes the tool logic, and it sends a `tool_result` back so that the conversation continues. The `grep` picks the `Anthropic::Models::ToolUseBlock` entries out of the message content, and `.first` takes the first of them.